Claude Fable 5 was given the job of rebuilding Base44's system prompt, a task the vibe-coding company had previously reserved for its most senior engineers. After about an hour of back-and-forth questions, the model ran on its own for four hours and returned 90% to 95% of what the team needed. Base44 used its A/B testing infrastructure to measure the changes and shipped them that afternoon, according to Anthropic's July 2026 customer story.